**Q: When I write a `--transform` path for an `ant` list command, do I start from the outer response wrapper and loop over its array?**

No. `--transform` in the `ant` CLI for the Claude API filters or reshapes a response before printing, using a GJSON path as the expression. On list endpoints it's applied to each item separately rather than to the envelope around them, so write the path as though you held a single item:

```bash
ant beta:agents list --transform "{id,name,model}" --format jsonl
```

```jsonl
{"id": "agent_011CYixHhtUP...", "name": "Coding Assistant", "model": "claude-opus-5-6"}
```

Each agent (a beta resource) yields one such line with those three fields. The exception is `--format raw`: there the transform runs against the pagination envelope, and the CLI doesn't auto-paginate.